Nadia's team does its development inside a container that runs without elevated privileges. When she starts Claude Code there with command confinement turned on, she sees `Can't mount proc on /newroot/proc`.

The line is printed by bubblewrap, one of the packages that Claude Code's Bash sandboxing needs on Linux and WSL2. Bash sandboxing limits where Claude's shell commands can write and which hosts they can reach, and bubblewrap can produce this error when Claude Code runs in an unprivileged container. The setting that addresses it is `sandbox.enableWeakerNestedSandbox`. It comes with a trade-off that Nadia should consider before using it: the setting exposes process information that the sandbox would otherwise hide.